To move from reading a sample Claude Code productivity report to producing one, a user starts from a ready-made prompt template. The sample in question is `sample-report-output.md`, a one-week example filled with sample data in Anthropic's GitHub repository `anthropics/claude-code-monitoring-guide`. That sample directs readers to a companion file for generating their own version, and the file holding the template is named `report-generation-prompt.md`.